Thinking blocks in the turns that follow a summary can stay valid, even though preserved thinking normally treats replaced history as an edit. Microsoft Foundry, Google Cloud Vertex AI, Claude in Amazon Bedrock (`bedrock-mantle`), Claude Platform on AWS and the Claude API all offer a way to do this, although each platform supports its own list of models. The mechanism is the append-only form of on-demand compaction, a beta enabled with `compact-2026-09-04`.